An LLM gateway connection for Claude for M365 can work without any stored gateway token if the user's Microsoft Entra access token serves as the credential. Two things must already be in place: an Entra app registration of your own, and a gateway able to validate Entra tokens. The command `/claude-for-msft-365-install:manifest` gives the steps. Alongside `entra_sso=1`, `graph_client_id`, and `entra_scope`, the manifest selects this mode with:

```text
gateway_auth_source=entra
```